How can a developer be sure that a replacement proxy works before sandboxes depend on it? A museum's exhibit-cataloguing team faces this question while upgrading self-hosted Claude Managed Agents from 0.16.0 on Kubernetes. The old proxy between the dispatcher, which manages sandboxes, and the server is being retired.

The first half of the change has two steps:

1. Run the "Stop running work" procedure up to and including step 3. The dispatcher and its sandboxes stop. The servers stay up.
2. Put the new proxy or address in place and read a session through it. A `200` response is the signal to go on. With any other result, the developer doesn't continue.

Stopping the dispatcher comes first because changing its proxy or `ANTHROPIC_BASE_URL` while it runs can make it delete sessions' files.